**Using a freshly auto-updated Claude Code plugin without restarting**

Suppose Claude Code's auto-update has fetched a newer version of a plugin to disk while you were working, and you want it in the current session. You have two routes. Waiting works, because the fetched versions are loaded by the next launch of Claude Code. To pick them up without leaving the session, type `/reload-plugins`, which brings the updated versions into the running session.